**The limit of 50 and the two wildcards in Claude Tag**

Fifty is the cap per scope on name-based bundle attachments in Claude Tag, and the count goes by bundle: a pattern holding two bundles is counted twice. Patterns for Slack channel names are lowercase. To stand in for a single character, use `?`; to stand in for a run of any characters, use `*`, as in `inc-*`. These constraints govern channel rules, the feature that gives a bundle to every channel whose name fits a pattern.